**I assumed a Zoom Scribe batch request takes one set of AWS credentials at the top of the body. Is that how the Zoom plugin's example does it?**

No. The Scribe batch submit example in the partner-built Zoom plugin for Claude (anthropics/knowledge-work-plugins) has no top-level credentials. The `input` object and the `output` object each carry their own `auth` block, and each block nests an `aws` object with three fields: `access_key_id`, `secret_access_key` and `session_token`. The same shape therefore appears twice in the request body:

```json
"auth": {
  "aws": {
    "access_key_id": "...",
    "secret_access_key": "...",
    "session_token": "..."
  }
}
```

One copy sits next to the S3 `uri` for the audio, and the other sits next to the S3 `uri` for the transcripts. The example shows `"..."` in place of real values.